A digital-forensics case manager written in Python needs one short function: given a customer, produce a web address that takes them to Anthropic's Verification Portal, where they can connect their own organization.

With the Anthropic Python SDK for the Claude API, that address is an enrollment link, created for the customer's existing user profile (the record that identifies an end customer's traffic):

```python
client = anthropic.Anthropic()

action_url = client.user_profiles.action_urls.create(
    "uprof_011CZkZCu8hGbp5mYRQgUmz9",
    action={"type": "enroll_end_user"},
)

print(action_url.url)
```

The first argument is the user profile's ID, and `action` names what the link is for. The link itself is read from `action_url.url`. It works for about an hour, so the function should run when the customer asks for the link. On Claude Platform on AWS, the Python call is `client.beta.user_profiles.create_enrollment_url()` instead.